Contractors come and go every few months at the design agency where Dele handles IT operations. He wants to know what he would have to do for each arrival and departure so that the right people can use Claude Code on the agency's Amazon Bedrock account.

If the agency runs the Claude apps gateway, the self-hosted control plane Anthropic introduced on June 29, 2026, each change is one step. Onboarding a developer means adding them to the organization's Identity Provider (IdP), the system that holds company logins. Offboarding means removing them from it.

This works because the gateway authenticates developers against the IdP and holds the upstream credential itself. Anthropic contrasts this with the earlier approach on Amazon Bedrock and Google Cloud, which meant provisioning a cloud credential per developer.